**A folder name with brackets in it**

Marta keeps the books for a small nonprofit, and her spreadsheets and scripts live in a folder called `Finance (2024)`. She wants a Claude Code permission rule covering edits in that folder and is about to rename it, worried that the brackets in the name will confuse the rule's own brackets.

No renaming or escaping is needed. A Claude Code permission rule takes the form `Tool` or `Tool(content)`, and parentheses inside the content are literal characters. This rule is valid exactly as written:

```text
Edit(./Finance (2024)/**)
```

What matters is the outer shape: the rule must end at its closing parenthesis. If Marta left off the final `)` or added text after it, Claude Code would skip the rule and report a "Malformed Tool(content) rule" in the invalid-settings dialog at interactive startup and in `claude doctor` output.